**Where Claude Agent SDK telemetry comes from**

The Claude Agent SDK does not generate telemetry itself. It launches the Claude Code CLI as a child process, talks to it over a local pipe, and passes configuration through to it. OpenTelemetry instrumentation is built into the CLI: it records spans around model requests and tool executions, emits token and cost counters as metrics, and emits structured log events for prompts and tool results. The CLI then exports straight to your collector.